**Is there a fix for Claude Opus 5.6's habits, or do I go back to 5.5?**

*It reads a lot, writes little, and starts editing code unannounced. I figured that's baked in.*

A prompt can adjust each habit.

- **Research:** with search or document tools, Claude Opus 5.6 might read more than the task needs. If that raises costs, tell it to keep research focused.
- **Writing:** it's more concise than Claude Opus 5.5 and, in rare cases, too terse for detailed work like legal review. Ask for full detail there.
- **Plans:** in agentic coding it might call tools before stating a plan. Ask for progress updates if users need the plan first.

Add these prompts in new conversations, which avoids editing earlier turns.